**I want to put AI Fluency for Scientists on my profile. How long is it, and I get a badge at the end, right?**

No badge comes with this one. AI Fluency for Scientists, a beta course on Claude Academy, awards no completion badge. As for length, it consists of 40 lessons and takes about 3 hours altogether. What you take away from those hours is working material: a workspace where Claude already knows your research, an agent that reports weekly on new papers in your field, and a five-task benchmark for judging whether a new model is better at your work.